`null` in a Claude Managed Agents agent update (`POST /v1/agents/{id}`) clears a field, but only certain ones. It works on `system` (the system prompt) and `description`. For the array fields `tools`, `mcp_servers` and `skills`, either `null` or `[]` does the clearing. `model` and `name` cannot be cleared; they can only be replaced. Omitting a field preserves it instead. This body empties two fields:

```json
{"description": null, "mcp_servers": []}
```